A hobby trader has tested a strategy several times and wants to know what operations exist for going back over those results. The TextToQuant plugin for Claude, which backtests plain English strategies on real market data, lists its tools by name. Those with backtest in the name are `get_backtest`, `get_backtest_data`, `edit_backtest`, `compare_backtests` and `cancel_backtest`. Two concern iterations: `get_iterations` and `diff_iterations`. Because TextToQuant parses a description into exact rules and returns a graded report, `explain_parse` and `explain_grade` are the names that match his questions about how the words were read and why a grade was given. The list also includes `get_analysis`, `custom_benchmark` and `export_pine`, and the plugin can export a strategy to Pine Script.